After moving to Ghostty on his Mac, a frontend developer notices that links from the team's CI notifications still launch Claude Code in Terminal.app. He looks for a way to point them at his new terminal.

Those notifications contain Claude Code deep links, `claude-cli://` URLs that open Claude Code in a new terminal window. On macOS, Claude Code remembers the terminal from your most recent interactive session and reuses it for deep links. The supported terminals are iTerm2, Ghostty, kitty, Alacritty, WezTerm, and Terminal.app.

The fix is to open Ghostty and start Claude Code there once:

```bash
claude
```

The next deep link he clicks will use Ghostty. This method is specific to macOS. On Linux the choice comes from the `$TERMINAL` environment variable first, and on Windows the order of terminals is fixed.